A host application acting on an MCP-served skill may want to know what `templates/` holds. If the skill's entry from `skills/list` or `skills/get` includes a `resources` manifest, that complete file list MAY supply the answer with no further request. The manifest cannot help when the entry reads `"resources": "dynamic"`, when the tree is not a skill, or when the host wants the server's present view without refreshing the entry first. For these cases SEP-2640, the Final Model Context Protocol Skills Extension proposal created 2026-04-23, provides `resources/directory/read`.